File checks in Inference hooks (beta, Claude Enterprise) don't check, or don't always check, content that a member doesn't upload on claude.ai. This includes files that Claude fetches or sends through a connector, and files that Claude moves from a linked computer. Text that syncs from a connected source, such as Google Drive, is in the same group. So are meeting content and files from Slack, Microsoft Teams, Discord or email.